Which side is proving its identity decides which Anthropic feature applies. When a workload of yours has to authenticate itself to the Claude API, the feature to use is Workload Identity Federation, part of the Claude Developer Platform. When Claude, acting as an agent in Slack channels, has to show your gateway, cloud account, or authorization server who it is, the feature is Claude Tag's Federated agent access, which runs only in that direction.